**`prompt.section`, `prompt.context`, and `skill.prompt` (Claude Code mods)**

These three events let a Claude Code mod change text that Claude reads apart from the user's submitted prompt, which belongs to `prompt.submit`. `prompt.section` covers each section of the system prompt. `prompt.context` covers the context sent with the first message. `skill.prompt` covers a skill's text. A mod handles any of them with a hook, an event handler registered through `on(eventName, handler)`.